Surf forecasts for a coastal school's app are written on Cloud Run, and lesson follow-up emails on GKE with Workload Identity. The first service already reaches the Claude API with its Google identity. The developer now wants the second one recognized as a separate caller and assumes Google must be registered again for the cluster.

In Anthropic's Workload Identity Federation, a federation issuer is the trusted signer of tokens, and a federation rule maps matching tokens to an Anthropic service account. The issuer `https://accounts.google.com` covers Cloud Run, Compute Engine (GCE), Cloud Functions, App Engine and GKE with Workload Identity, so the existing one is reused. The developer adds a second rule with the same `issuer_id`, matching the email service's own `sub` and `email` claims.

One exception applies: GKE pods that use the cluster's own OIDC issuer, without binding to a Google service account, have a cluster-specific issuer instead.